**Writing a Python function that always triggers a sentiment tool**

To have every tweet scored by one tool, a function keeps passing the whole list of tool definitions, selects a model that allows forcing, and adds one argument that names the required tool. That argument is `tool_choice` on `client.messages.create` in the Anthropic Python SDK, where `client` is an `Anthropic()` instance and `tools` is the list of definitions:

```python
def analyze_tweet_sentiment(query):
    response = client.messages.create(
        model="claude-haiku-5-5",
        max_tokens=4096,
        tools=tools,
        tool_choice={"type": "tool", "name": "print_sentiment_scores"},
        messages=[{"role": "user", "content": query}],
    )
    print(response)
```

Swapping Claude Haiku 5.5 for Claude Opus 5.5, Claude Sonnet 5.5 or Claude Fable 5.1 would cause a 400 error, since those models refuse forced tool choice.